# Worked Example: A Plaintiff-Side Solo Runs the Setup Interview

Consider a hypothetical lawyer who practices alone and mostly represents plaintiffs in employment cases. She installs the litigation-legal plugin from Anthropic's claude-for-legal GitHub repository and runs its setup skill:

```
/cold-start-interview
```

**Routing.** Her role is `solo`, so the skill directs Claude through the Solo path and afterwards through the Firm-associate path. An `in-house` or `firm-associate` user would skip the Solo path. She is not asked about ASC 450 reserves, board memos, outside-counsel oversight or a settlement-authority ladder up to a general counsel, since the skill holds that these do not apply to solo practice.

**Section S1, Practice shape and caseload.** Claude is to ask five things:

- roughly how many active matters she carries, and how many is too many;
- her matter mix, in rough plaintiff and defense percentages and by practice area, for which a sentence is enough;
- the states and courts where she practices, including federal if relevant;
- typical case duration, which helps downstream skills scale effort and deadline horizons;
- capacity flags, meaning the point at which she stops accepting cases.

**Section S2, fee structure.** The skill calls fee structure the main driver and offers four types: contingency, hourly/retainer, flat fee and mixed. Contingency is the default assumption for plaintiff-side personal injury, employment and consumer work, so it is the starting assumption in her case. If she confirms it, the follow-up questions are her standard percentage, how it differs pre-suit and post-suit, who advances costs (client, firm or hybrid), and the exposure at which she stops taking a case on contingency. Had she chosen hourly/retainer, the questions would have been her rate, standard retainer and trust-account mechanics.